An admin who wants to know which legal terms govern EFS on Claude Platform should look at the agreement that the organization has with Anthropic, such as the Service Specific Terms, the Commercial Terms of Service, and the Internal use only terms. The feature offered under that agreement, currently in beta, is Enterprise Frontier Safeguards, abbreviated EFS.